`$client->files->upload()` sends a file to the Claude Files API from the Anthropic PHP SDK (0.43.0 or later, with no beta header). For a file on disk, import `Anthropic\Core\FileParam`, open the file, and wrap the handle in `FileParam::fromResource()` along with its content type. The call returns an object whose `id` property identifies the stored file, which later messages use to refer to it.

```php
use Anthropic\Core\FileParam;

$file = $client->files->upload(
    file: FileParam::fromResource(fopen('meeting_notes.txt', 'r'), contentType: 'text/plain'),
);
echo $file->id, "\n";
```